**Q: While I'm in Claude's analytics chat, can I upload a budget spreadsheet, or have Claude search the web for something? It's still Claude, so I'd expect the usual tools.**

Those tools aren't there. Analytics chat, available on the Enterprise plan, is scoped to your organization's usage data and handles analytics questions only. Web search, file uploads, and connectors are all unavailable in it. If you ask something unrelated to your organization's usage, Claude will suggest starting a regular conversation instead. Use analytics chat for questions like "What's our cost per active user?" and move other work to a regular conversation with Claude.